**Q: "Tunnel" sounds to me like Anthropic dials into our network. Won't that mean punching a hole in the firewall?**

It works the other way around. An MCP tunnel is a path from Claude to a private Model Context Protocol (MCP) server, but the tunnel's connections start inside your network. Since your side opens them, your firewall doesn't need inbound rules.

That direction is what makes MCP tunnels suitable when you can't allow inbound traffic from Anthropic's IP addresses, or when the server can't have a public endpoint. You can get them in Claude Enterprise by asking your Anthropic account team. On Claude Platform they're in research preview, and you request access.